Hana maintains the backend of an accessories retailer and wants the shopping assistant to know, before the first chat, that a customer bought an olive tote in January. She needs one call that puts a text file where the agent will find it. In Claude Managed Agents (public beta; the API may change before general availability), that place is a memory store, a set of files that persists across sessions. With the Anthropic Python SDK she writes:

```python
seeded = client.beta.memory_stores.memories.create(
    store.id,
    path="/purchase-history.md",
    content="## Recent purchases\n- Canvas tote, olive, $89 (Jan 2026)\n",
)
print(f"Seeded {seeded.path}")
```

Here `store` is the customer's existing memory store. The returned object exposes `.path`, so the script prints `Seeded /purchase-history.md`. The call has to run before the store is deleted, which matters in a notebook that ends with cleanup code.